**Scoping a long Claude Code session**

Scoping the work is part of steering a long Claude Code session toward a result that can be trusted. A developer moving beyond single prompts has a specific tool for this purpose, and it is called plan mode. Learners meet it among the steering skills in Claude Code in Action, a course on Claude Academy.